**Test server for connector sign-up**

A test server, in sign-up with Claude from a connector (beta), is a copy of the developer's connector and its authorization server that the connector's listing doesn't use. Having one is a prerequisite for building the feature. For testing and review, the developer also needs a Claude Console Admin who manages the listing on claude.ai with the same Claude account.